The `law-student` plugin in Anthropic's Claude for Legal repository has three agents for class preparation. Case Briefer briefs a case in the student's preferred format. Outline Builder builds or extends an outline, also in the student's format, from class notes and the casebook. Cold Call Prep predicts the professor's questions and drills them before class. Each is a slash command:

```
/law-student:case-brief
/law-student:outline-builder
/law-student:cold-call-prep
```